**A missed call after resuming mid-list**

Resuming where you left off sounds efficient, but it can hide a tool call that needs an answer. Claude Managed Agents sessions that use async tools (beta, header `managed-agents-2026-04-01`) can make an event readable later than one that comes after it. The last event your client saw is therefore an unsafe starting point after a reconnect. The reliable approach is to list the events of each thread again from the beginning.